Dynamic workflows in Claude Code have, among the use cases Anthropic lists, large migrations and modernization efforts. The company says Claude can handle framework swaps, API deprecations, and language ports spanning thousands of files end-to-end. Another listed use is critical work that needs checking twice. When a wrong answer is costly, a workflow gives Claude independent attempts at the problem and adversarial agents that work to break the result before the user sees it.